Several decisions in a Claude Managed Agents setup belong to the user, even when an assistant writes the files and runs the `ant` CLI. One is any plan that creates or changes something the assistant did not write. Another is the use of `--force` or `--prune`. A third is `--yes`, without which `ant apply` in a terminal-less shell only prints the plan and exits. To give the user something to judge, the assistant first shows a complete, field-by-field preview that alters nothing, produced by `ant apply --dry-run -v <files>`.